`async_tools` can't be `null` in a request that creates a Claude Managed Agents session (beta, header `managed-agents-2026-04-01`). This value returns a 400:

```json
"async_tools": null
```

For a session without async tools, omit the field or use this value:

```json
"async_tools": {"type": "disabled"}
```

In both accepted cases, the response has `{"type": "disabled"}`.